Archiving a newsletter silently in the email-agent demo of Anthropic's claude-agent-sdk-demos repository takes two calls in a listener (an event-driven TypeScript script), each given the email's `messageId`:

```typescript
await context.archiveEmail(email.messageId);
await context.markAsRead(email.messageId);
```

A developer who wants to be told about each archived email follows them with a `context.notify` message using `priority: "low"`. That third call can be kept or removed. The full sequence, notification included, appears in the example listener `auto_archive_newsletters`.